# Decision guide: when to ask Claude Code for an artifact

Since an announcement on June 18, 2026, Claude Code has been able to capture a session's work in progress as an artifact, a live, interactive web page that can be shared and that updates as the session works. The questions below help a team judge whether an artifact suits a given piece of work.

**Do other people need to follow the work?** Anthropic's case for artifacts rests on shared work. It says they make collaboration easier, leaving teams more time for building and less spent communicating status updates.

**Is the work still changing?** Artifacts update themselves while the session runs. A release checklist that fills itself out as work gets done is one of Anthropic's examples.

**Would readers benefit from exploring it?** The pages are interactive. A dashboard can be filtered and sorted, and PR walkthroughs and system explainers are pages that colleagues can open and explore.

**Is it a debugging task?** Anthropic reported that debugging was among the most common uses in its own internal testing. In the typical case it describes, Claude Code goes through logs, publishes a timeline, suspect commits and an error-rate chart, and republishes as the investigation advances. The team and its stakeholders then share one view and one context.

**What have your admins set?** Access to artifacts is managed by an organization's administrators, who have an org-level toggle and role-based scoping. Admins also set retention policies, and the compliance API gives them visibility across the organization.